**Every tool call needs a matching result in MCP sampling**

With the Claude API, parallel tool calls all have to be answered in one go, and a Model Context Protocol (MCP) sampling rule reflects that. A tool call, carried as `ToolUseContent` in an "assistant" message, MUST be paired with a tool result, carried as `ToolResultContent` in a "user" message, that points to the call's `id`. The finalized proposal SEP-1577 (created 2025-09-30, not updated for later changes) places this balancing requirement on `CreateMessageRequest.messages`.